A product manager keeps leaving Zoom calls without a clear record of who agreed to do what, and she asks an engineer whether a meeting helper could pull tasks out of the transcript. The engineer checks the official Zoom repositories listed in the Zoom plugin for Claude (Anthropic's knowledge-work-plugins repository) and finds three samples tied to RTMS, Zoom's Real-Time Media Streams. The closest match is `zoom_rtms_langchain_sample`, which uses LangChain with transcripts to produce action items. For a general assistant, `rtms-meeting-assistant-starter-kit` is a meeting assistant starter kit. Both appear under the RTMS heading. The third, `arlo-meeting-assistant`, is an RTMS-powered meeting assistant, but it is filed under the Zoom Apps SDK heading, so someone scanning only the RTMS entries would miss it.